**Q: I assumed the `code-quality` example in plugin-dev runs a shell script before each file edit to check standards. Is that how it works?**

No. The check before edits is a prompt hook, not a script. In `hooks/hooks.json` of the sample `code-quality` plugin in anthropics/claude-plugins-official, the `PreToolUse` entry uses the matcher `"Write|Edit"` and holds one hook with `"type": "prompt"` and `"timeout": 30`:

```json
{
  "type": "prompt",
  "prompt": "Before modifying code, verify it meets our coding standards from the code-standards skill. Check formatting, naming conventions, and documentation. If standards aren't met, suggest improvements.",
  "timeout": 30
}
```

The prompt tells Claude to check formatting, naming conventions and documentation against the plugin's `code-standards` skill before modifying code, and to suggest improvements if the standards aren't met. The plugin's shell script is attached to the `Stop` event instead.